Kwame, a freelance developer, is building a meeting analysis tool for a training company that teaches over Zoom. Sound, picture and text are all arriving from the meeting, and he needs to decide which service should handle each.

The partner-built Zoom plugin in Anthropic's knowledge-work-plugins repository offers a model in its AI Integration guide. Its example AI pipeline architecture gives every RTMS (real-time media streams) stream a dedicated processor. Audio goes to speech-to-text, with Deepgram named as the service. Video goes to face/OCR (optical character recognition) detection. The transcript goes to an NLP (natural language processing) pipeline, labelled OpenAI GPT.

For the audio branch, the guide shows each chunk being forwarded to a live Deepgram transcriber:

```javascript
const deepgram = new Deepgram(DEEPGRAM_KEY);
const transcriber = deepgram.transcription.live({
  punctuate: true,
  interim_results: true,
  language: 'en-US'
});

rtmsClient.on('audio', (audioChunk) => {
  transcriber.send(audioChunk);
});
```